The BannerWise oncology pilot at Banner Health had processed over 1,400 clinical notes since June 2025, according to Anthropic's case study of the health system. BannerWise is Banner's enterprise AI platform, powered by Claude Sonnet 4.5. In oncology, it helps physicians and medical scribes with chart preparation by synthesizing patient records into comprehensive documentation.